**Q: What does a Managed Agents sandbox worker authenticate with on Claude Models on Google Cloud (Anthropic managed), and can I reuse a prebuilt one?**

It uses Google Cloud credentials, which take the place of the environment key. On that platform you write the worker yourself.

For custom tools, meaning tools that your own code runs, your worker has to return the results. After the agent emits `agent.custom_tool_use`, run the tool and send its output as a `user.custom_tool_result` event, one for each custom tool's result. A declared tool that no worker or client serves leaves the session paused with a `requires_action` stop reason. As with any hand-written worker, have yours act on each custom tool call's permission outcome.